**Q: Our Conditional Access policy requires a compliant device. For Claude Desktop on 3P with Microsoft Foundry, will switching from device code to the browser sign-in get us through it?**

Not by itself. Neither the device-code flow nor the browser flow can satisfy, on its own, a Conditional Access policy that requires a compliant or managed device or token protection. The flow that does is the broker flow: set `inferenceFoundryAuthFlow` to `broker`. It works because the operating system's native Microsoft identity broker is what issues the token. Browser sign-in helps with a different policy, the kind that blocks the device-code authentication flow, since that block doesn't apply to it. With `broker`, confirm that each device meets the OS identity broker's platform requirements.